**I work in policy and have no epidemiology training. Is the PopHIVE plugin for Claude meant only for scientists?**

It isn't limited to scientists, going by how it is presented. The Claude marketplace listing for the PopHIVE Public Health Data plugin calls it "perfect for epidemiologists, public health researchers, policy makers, and anyone analyzing population health trends." Policy makers are named outright as one of the intended groups, and the last phrase extends the audience to people in any role who study health trends across a population. That description is the listing's own claim about who the plugin suits. The data it offers covers areas such as immunizations, hospital capacity and chronic conditions.